**Upgrading a live conversation to a newer Claude model: will the prefix check fail?**

Not because of the switch alone. The `model` field isn't part of the conversation record, so changing it is not an edit for the preserved-thinking prefix check, which verifies that the conversation before a replayed thinking block is unchanged.

A different test does apply. Each thinking block's `signature` records the model that produced it, and the model check asks whether the current model reads that model's blocks. Its result is reported as `model_binding_mismatch`. As of 2026-09-03, as observed on the Claude API with `claude-opus-5`, `claude-opus-5-5`, `claude-fable-5` and `claude-fable-5-1`, a block the current model could not read was dropped, and the switch did not fail the request. Track that outcome separately from prefix failures.